**Error: budget under the minimum**

```text
thinking.enabled.budget_tokens: Input should be greater than or equal to 1024
```

The Claude API returns this 400 `invalid_request_error` when `budget_tokens`, the fixed budget used by extended thinking, is too small. The floor is 1,024, and that value itself is accepted. Setting `budget_tokens` to 1,024 or any higher value that meets the other budget rules clears the error.